**Q: I was poking around the Anthropic SDK for TypeScript and found a folder called `src/_vendor/partial-json-parser`. Did Anthropic write that parser from scratch?**

No. The partial JSON parser in `@anthropic-ai/sdk` is vendored, meaning its code was copied into the SDK's own repository (`anthropics/anthropic-sdk-typescript`) from another package. The origin is the npm package `partial-json-parser`, listed at https://www.npmjs.com/package/partial-json-parser. The copy kept in `src/_vendor/partial-json-parser` was updated to use TypeScript, and its `parser.ts` carries local changes. Those changes affect how the parser treats text that is not truncated JSON, literals cut off at the end of the text, and scalars that sit next to each other, so the vendored file differs from the npm original.